**Q: I'm filling in our 2026–2027 roadmap. Could Claude Sonnet 4.6 disappear in, say, December 2026?**

It won't be retired that early. The retirement commitment for Claude Sonnet 4.6 is "not sooner than February 17, 2027", which is one year to the day after its release on February 17, 2026. December 2026 falls inside that protected period.

Read the 2027 date as a floor. It marks the earliest point at which retirement could happen, and it is not an announced shutdown day. The model's lifecycle status is "Active (legacy)": you can still call it, while Claude Sonnet 5.6 has taken over as the current Sonnet model. For roadmap purposes, February 17, 2027 is the date up to which you can rely on Sonnet 4.6.